**Q: I'm new to Anthropic's legal plugin and can never remember the category names. If I type `/legal-response` with nothing after it, it just won't do anything useful, right?**

That's mistaken. The legal-response skill in Anthropic's Legal Productivity Plugin drafts replies to common legal inquiries from templates, and the first step of its workflow is to identify the inquiry type, meaning the category of request being answered, such as `nda` or `subpoena`. When you give no type, the skill tells Claude to ask what type of response you need and to show the available categories. An ambiguous type gets the same treatment: Claude is told to display the categories and ask for clarification.